**Worked example: recovering from a timeout while creating a Claude Tag Bundle**

A script provisions a Bundle through Anthropic's beta Organization API. A Bundle is a Claude Tag object with a name, description and instructions, and it can hold Plugins, GitHub repository access, credentials and domains. The script sends Create Bundle:

```
POST /v1/organizations/claude_tag/bundles
```

The request times out, so the script cannot tell whether the Bundle was created.

Resending at once risks a duplicate. Two Bundles are allowed to have the same `display_name`, so the name does not stop a repeat, and sending the request again creates a second Bundle. Anthropic's API reference gives a procedure for a timeout or a 5xx error: wait briefly, then list the Bundles before sending the request again.

After a short pause, the script calls List Bundles:

```
GET /v1/organizations/claude_tag/bundles
```

The response is sorted newest first by `created_at`, which puts a recently created Bundle near the top. Bundles that Claude Tag manages for itself do not appear in this list. The script has two possible outcomes:

- **The Bundle is listed.** The first request succeeded, and the script moves on without resending.
- **The Bundle is absent.** The script sends Create Bundle again.

A successfully created Bundle starts empty. It grants nothing and is not attached to anything.

A limit on Bundles also applies. Create Bundle returns 400 if the organization already has 400 or more Bundles.